**Does an MCP token end up in the agent's container?**

*Newbie question! I saved the credential for my MCP server in a vault. If the agent pokes around with shell commands, will it find the token somewhere?*

No. In Claude Managed Agents (beta), vault secrets are kept outside the sandbox, and an MCP credential never enters the sandbox at all. The `bash` and file tools run inside the sandbox, so the credential is not there for them to find.

What limits an MCP credential is the MCP server URL it is for. The vault does not reduce the credential's permissions, which you limit at the service that issued it. The Managed Agents security settings also do not secure the MCP server itself.